`hosts`, `ports`, `methods`, `hosts_truncated`, `ports_truncated`, `path_pattern_count` and `action` describe a Claude Tag domain entry in the Activity Feed events `ccr_agent_proxy_rule_created` and `ccr_agent_proxy_rule_updated`. `hosts` holds the entry's hosts. `ports` and `methods` are empty if the entry matches all of them. The two truncation flags are `true` when a long list was cut. `path_pattern_count` counts path patterns, and `action` is `allow`, `deny` or `require_approval`. For an organization that uses a customer-managed encryption key, or couldn't be checked for one, fields such as `hosts` and `methods` are always empty. The Claude Tag API is in beta for Claude Enterprise organizations only.